A 1M-token context window paired with 128K tokens of max output on the synchronous Messages API describes Claude Haiku 5.5, Claude Sonnet 5.6, Claude Opus 5.6 and Claude Fable 5.2 alike. One legacy model has the same pair of limits, so moving from it to any of those four leaves both numbers unchanged. That model accepts images alongside text, answers only in text, and is named Claude Sonnet 4.6.